**Google Cloud Vertex AI: gaps in Claude support**

Google Cloud Vertex AI, which Anthropic's documentation names "Claude Models on Google Cloud (Google managed)", offers two Claude server-side tools. One is tool search, and the other is the basic `web_search_20250305` web search, without `_20260209` dynamic filtering. Web fetch, code execution and the advisor tool are not supported. Neither are Agent Skills (Messages API), programmatic tool calling, the MCP connector, Managed Agents, self-hosted sandboxes, message threads, `inference_geo` data residency, OpenTelemetry API spans, Message Batches, the Files API or the Models API.